**How long does my JSON schema hang around after a Claude structured outputs call? And are the prompt and reply kept with it?**

The JSON schema is cached for up to 24 hours since its last use. The window is measured from the most recent use, not from the first. The schema is the only item cached: with structured outputs, your prompts and Claude's outputs are not stored.

For zero data retention (ZDR), the feature's eligibility is qualified rather than unconditional, and restrictions apply to Covered Models. These same terms extend to strict tool use, meaning tools defined with `strict: true`, because that feature uses the same grammar pipeline as structured outputs.